Markdown mode, the default readable-text output for MCP tools in the mcp-builder skill's Node/TypeScript MCP Server Implementation Guide (SDK v2), has its own convention for paginated results. The guide advises list and search tools to end the Markdown text with an instruction on how to get more results. Its example line names the `offset` argument and the value to pass on the next call:

```
More results: call again with offset=20.
```